**Q: Claude Sonnet 5.5 returns perfectly shaped JSON for my invoice totals, but the sums are sometimes wrong. I'm at `low` effort with structured outputs. What's going on?**

The model has probably skipped its thinking. Asked for a JSON answer to something that takes a few steps, like adding up figures from a document, applying a rule or ranking items, Claude Sonnet 5.5 often answers straight away, especially at `low` and `medium` effort.

Structured outputs, the Claude API feature that makes the response text match your schema, leave nothing but JSON in that text. Thinking is therefore the only place where the working can happen, and answers can be less accurate without it. Use adaptive thinking, and either end the system prompt with "Think the problem through before you answer." or run at `xhigh` effort.